**Requesting a budget spreadsheet as a real Excel file**

For a budget delivered as an Excel file, a Claude Messages API request combines a pre-built Agent Skill from Anthropic with the code execution tool that Skills run through. This Python SDK call does both:

```python
client = anthropic.Anthropic()
response = client.messages.create(
    model="claude-opus-5-6",
    max_tokens=4096,
    container={
        "skills": [{"type": "anthropic", "skill_id": "xlsx", "version": "latest"}]
    },
    messages=[
        {
            "role": "user",
            "content": "Create an Excel file with a simple budget spreadsheet",
        }
    ],
    tools=[{"type": "code_execution_20250825", "name": "code_execution"}],
)
```

The tool's type is `code_execution_20250825`, and the Skill selected in `container` is `xlsx`.